Converse, on Amazon Bedrock (bedrock-runtime), does not carry Claude's mid-conversation system messages. These are `{"role": "system"}` messages appended inside the `messages` array at the point where a new instruction starts to apply, and they leave the cached prompt prefix unchanged. The Messages API feature is marked available on bedrock-runtime with one condition attached: it works through InvokeModel only. Code that sends its requests with Converse falls outside that availability.